Users of a project-management tool press its support chat with three kinds of question: when a Gantt view will ship, how the tool compares with a rival, and whether a discount can be guaranteed. The developer wants the bot to commit to none of these. Anthropic's customer support agent guide covers all three with prompt guardrails, written rules stored in a Python constant called `ADDITIONAL_GUARDRAILS`. Its car insurance example on Claude Opus 5.6 words them this way:

```text
3. Do not speculate about future product offerings or company plans.
4. Don't make promises or enter into agreements it's not authorized to make.
You only provide information and guidance.
5. Do not mention any competitor's products or services.
```

Rule 3 covers roadmap guesses, rule 4 bars unauthorized commitments and confines the bot to information and guidance, and rule 5 keeps rivals out. None of the three names insurance, so they carry over unchanged.